**One heavy job that starves the others**

A genomics visualization startup runs an agent that renders charts from large data files. Now and then a single job eats the host's memory and slows everything else in the same process. The team's workaround is a script that wipes the folder and restarts the process.

For self-hosted Claude Managed Agents (beta, on the Claude API and Claude Platform on AWS), the better fit is sandbox per session. Here a poller claims sessions from the queue and launches a fresh sandbox for each one, instead of running tool calls itself in a shared directory. It is the choice for stronger isolation: a fresh filesystem, resource limits, or network controls for each session.

Resource limits address the memory problem, and the fresh filesystem retires the wipe script. Both the `ant` CLI and the Python, TypeScript and Go SDK workers support it, and a Helm chart is available for Kubernetes.